Centralized Management changes who re-enables certain keys for the Claude Compliance API. When the parent organization is enrolled, a disabled key that works across all organizations is re-enabled by a parent organization owner. The owner does this on the API keys page of admin.claude.com, at `admin.claude.com/api-keys`. This addresses the 401 message `API key has been deactivated.` only for a disabled key, since a deleted key cannot be restored.